**Q: Our Owner saved the Salesforce credentials in Claude, so everyone's connected under one shared login now, right?**

No, members don't share a login. The consumer key and consumer secret that the Primary Owner or Owner saved configure the Salesforce MCP connector for your Claude organization. After that, each member signs in to Salesforce with their own account the first time they use the Salesforce in Claude plugin.

Tell your team to expect that sign-in on first use. Claude then works as each person's own Salesforce account and sees only what that person's permissions allow. Salesforce in Claude is in beta on all paid Claude plans, for organizations Salesforce approves through its beta sign-up.